`DISABLE_LOGIN_COMMAND` and `DISABLE_LOGOUT_COMMAND` are Claude Code environment variables that each hide one command when set to `1`. The first hides `/login`, which is useful when authentication is handled externally via API keys or `apiKeyHelper`. The second hides `/logout`. Setting both before launch removes the two commands from the session:

```bash
export DISABLE_LOGIN_COMMAND=1
export DISABLE_LOGOUT_COMMAND=1
claude
```